App-behavior keys, the Claude Desktop settings for things like update policy, restart window and network proxy, worked differently before version 18.19841.0. Most of them formed one group, and a managed profile that set any member made Claude Desktop ignore other sources' values for the whole group. For devices on those versions, an administrator puts every app-behavior key that is in use into the profile.